Which check should find the reasoning blocks in a Claude response handled in PHP? Comparing the block's `type` property with the string `'thinking'` does the job, and so does testing the block's class. If PHPStan should know the block's exact type inside the branch, the class test is the one that narrows it. In the Anthropic PHP SDK that test is `instanceof ThinkingBlock`.

```php
use Anthropic\Messages\ThinkingBlock;

foreach ($message->content as $block) {
    if ($block instanceof ThinkingBlock) { // narrows $block for PHPStan
        echo $block->thinking;
    }
}
```